Picture a team that switched its Claude Enterprise MCP tunnel to a fresh certificate authority (CA), then reverted to the previous one. A token later leaks. Some proxy, perhaps on an added host, might still be serving a certificate issued from the CA that the team abandoned. Where that is possible, the engineer's list of expected CAs must include one more entry before the Owner compares it: the fingerprint of the new CA.